For a minimal Claude Code transcript that holds just the last prompt, one line summarizing tool calls with edit diffstats, and the final response, start sessions in focus view. A terminal session must be on the fullscreen renderer for that view to work. The other starting views are `"verbose"`, with tool output in full, and `"default"`, with tool output truncated. All three are values of the `viewMode` settings key.

```json
{
  "viewMode": "focus"
}
```